**Q: We switched our Anthropic telemetry destination to `content` for a while to debug something. If I just delete the `content_mode` line from the Terraform config, it falls back to the default, doesn't it?**

A: It doesn't. When you remove `traces.content_mode` from the configuration of an `anthropic_beta_telemetry_destination` in the Anthropic Terraform provider, the destination keeps its current value. A destination set to `content` therefore keeps exporting content, which means model prompts, responses, and tool inputs and outputs. To go back, set the value explicitly:

```terraform
traces = { content_mode = "metadata_only" }
```